The monthly API credits bundled with Claude's Max, Ultra, and Team plans are meant for running a subscriber's own apps and agents on the Claude Platform. According to Anthropic's announcement of October 7, 2026, the credits make this possible without adding a payment method, since the allowance already comes included with the subscription plan.